**How to give an MCP server's tools to the Go SDK tool runner**

This procedure connects an MCP server to the beta tool runner in the Go SDK for the Claude API. The tool runner is the helper that repeats the cycle of model request, tool execution and tool result. The SDK turns the server's tools into runner tools, so you don't convert schemas or results yourself.

First, install the helper package:

```
go get github.com/anthropics/anthropic-sdk-go/v2/mcp
```

Second, import it next to the MCP Go SDK. Both paths end in `mcp`, and the MCP Go SDK is given the alias `mcpsdk`:

```go
import (
    "github.com/anthropics/anthropic-sdk-go/v2/mcp"
    mcpsdk "github.com/modelcontextprotocol/go-sdk/mcp"
)
```

Third, create an MCP client and open a session. Here a `CommandTransport` wraps the `mcp-server` command:

```go
mcpClient := mcpsdk.NewClient(&mcpsdk.Implementation{Name: "my-app", Version: "1.0.0"}, nil)
session, err := mcpClient.Connect(ctx, &mcpsdk.CommandTransport{Command: exec.Command("mcp-server")}, nil)
if err != nil { log.Fatal(err) }
defer session.Close()
```

The session has to remain open until the runner is done, which is why the close is deferred.

Fourth, list the server's tools, convert each one, and build the runner. In this code `client` is the Anthropic client and `params` is your `anthropic.BetaMessageNewParams` value:

```go
var tools []anthropic.BetaTool
for mcpTool, err := range session.Tools(ctx, nil) {
    if err != nil { log.Fatal(err) }
    tool, err := mcp.NewBetaTool(mcpTool, session)
    if err != nil { log.Fatal(err) }
    tools = append(tools, tool)
}
runner := client.Beta.Messages.NewToolRunner(tools, anthropic.BetaToolRunnerParams{BetaMessageNewParams: params, MaxIterations: 5})
```

Run it in the same function, for example with `runner.RunToCompletion(ctx)`, so that the deferred close happens afterward.